**Fetching only what changed last week**

Hana's weekly job downloads every Claude Academy course record at her university and discards the unchanged ones. The Claude API's List Academy Enrollments endpoint can filter by update time instead. The parameters `updated_at[gt]`, `updated_at[gte]`, `updated_at[lt]` and `updated_at[lte]` take RFC 3339 timestamps and can be combined. She sets `order_by=updated_at` as well.

```bash
curl -g "https://api.anthropic.com/v1/organizations/academy/enrollments?order_by=updated_at&updated_at[gte]=2026-12-01T00:00:00Z&updated_at[lt]=2026-12-08T00:00:00Z" \
    -H 'anthropic-version: 2026-10-21' \
    -H "Authorization: Bearer $ANTHROPIC_API_KEY"
```

The lower bound is loose: `[gte]` and `[gt]` also return enrollments updated slightly before the timestamp. Her job may see a record from the previous window again, so it should match records by `id`.

The call takes an Admin API key with the `read:academy` scope. It works for Claude Enterprise organizations only, not for Claude Platform (Claude Console) organizations or those with HIPAA readiness enabled.